**How do I keep a conversation on the model that took over after a refusal?**

*Once a backup model answers, I'd like later turns to go straight to it. How, and how many of these state objects should I make?*

Use a `BetaFallbackState` with the Claude SDKs' client-side refusal fallback middleware (beta). The state holds the position of the fallback list entry that took over, and requests sharing it start at that entry. Create one per conversation, or one for any wider scope whose requests should move together. In Python:

```python
state = BetaFallbackState()
with state:
    ...  # beta-namespace Create a Message calls for this conversation
```

TypeScript passes `new BetaFallbackState()` through the `fallbackState` request option, and Go uses `betafallback.WithBetaFallbackState(state)`.